`skipApprovalsEnabled` is a setting that administrators control in Claude Desktop on third-party (3P), the deployment mode that routes model inference through a provider the organization configures. Setting it to `true` makes a task in the Claude tab offer the **Skip all approvals** mode. This applies in Claude Desktop 20.3155.0 or later.